**New to oncall here. Our bandwidth between two regions jumped. Which of the claude-tag-oncall chart shapes covers that?**

That is a job for the ingress/egress graph, which shows what flows in and out at a boundary. The claude-tag-oncall plugin's charts reference defines it for traffic, bandwidth, saturation or cost questions asked at such a boundary. A region pair like yours is one of its listed examples, and the others are a cluster edge, a load balancer and a third-party API. The two other fixed shapes serve different questions: the time chart covers where the wall-clock of one thing with an id went, and the volume graph covers one metric over time.